**Worked example: what a brand sees about creators in Hermoso Creators & Affiliates**

Suppose a company that sells running shoes uses the Hermoso Creators & Affiliates plugin for Claude. It meets information about creators at two points, once while searching and once while reviewing a creator campaign, the kind of campaign in which it pays creators for posts.

*Searching.* The company uses the find-creators skill with trail running as its niche. The skill looks through three places for organic content: TikTok, Instagram Reels and YouTube. What comes back is a list of creators who post about trail running, ordered by the alphabet, with public counts such as posts found. The plugin's listing says that these creators carry no rating, so a name near the top is there because of its spelling. The company can keep the creators that interest it on a shortlist.

*Reviewing.* Later, with a Hermoso campaign under way, the company turns to the review-campaign-posts skill to go over what creators submitted. Two groups are waiting. Some creators are waiting to join the campaign, and some posts are waiting for a decision. The pending posts come with views, likes and comments, and those numbers are the ones reported by each platform.